Creating a cluster, upgrading one, managing database users and IP access lists, and looking at cluster metadata across several projects and organizations are infrastructure tasks in MongoDB Atlas. Claude can handle them when the MongoDB Atlas plugin from the Claude marketplace is added. The plugin's listing presents this set of abilities as one of its key features, the management of Atlas infrastructure, and states that metadata inspection extends across a user's projects and organizations.